Wen, a data engineer, runs the test command for her Python MCP (Model Context Protocol) server and waits for a window to appear. Nothing pops up. The terminal shows some output and she wonders whether the launch failed.

The command she ran starts the MCP Inspector, the browser-based debugger in the Python MCP SDK:

```
mcp dev mcp_server.py
```

It prints a local URL that begins with `http://127.0.0.1:6274`. The inspector may not open by itself, and in that case the fix is manual: Wen finds the printed URL in her terminal, copies all of it, and pastes it into her browser. The address `http://127.0.0.1:6274` is only how the URL starts, so she should take the full printed line and not retype that opening part from memory.